**Who is Balyasny Asset Management, and why does the name come up in connection with Claude Fable 5?**

Balyasny Asset Management, usually shortened to BAM, is a global, multi-strategy investment firm. It manages roughly $38 billion in assets and has a team of roughly 2,000 investment professionals and staff. The link to Claude Fable 5 is an interview that Anthropic published on September 17, 2026, titled "Working at the frontier: How Balyasny Asset Management evaluates and governs Claude Fable 5." In it, the firm's Chief AI Officer, Charlie Flanagan, discussed how BAM evaluates new models on thousands of real financial tasks, why it built its own platform for running agents, and what changed with the launch of Claude Fable 5.